When 8 or more posts are waiting for approval in Bolta, the Claude marketplace listing for the Bolta for Social Media plugin points to a component built for that backlog. It goes through all that awaits the user's yes, weighs it against the user's voice, best posts and already scheduled content, and hands back numbered approve, edit or drop advice. The component is called clearing-house.